# Design note: a per-thread status panel for Managed Agents sessions

**Goal.** Show one row per thread for a Claude Managed Agents session (beta, Claude API), using the session's events.

**State model.** Four event types drive each row:

| Event type | Meaning |
|---|---|
| `session.thread_status_running` | The thread has begun executing. |
| `session.thread_status_idle` | The thread has yielded and is awaiting input. |
| `session.thread_status_rescheduled` | A transient error occurred and the thread is retrying automatically. |
| `session.thread_status_terminated` | The thread has ended and will accept no further input. |

All four include `session_thread_id`, the public `sthr_` ID of the thread, and `agent_name`. Rows are keyed by the first and labeled with the second.

**Where the events come from.** A thread status event is emitted on that thread's own stream. When the thread is a child thread, the event is also cross-posted to the primary stream. The panel therefore follows child status from the primary stream and does not open one stream per child for this purpose.

**Explaining idle rows.** An idle row displays the event's `stop_reason`, which uses the same five kinds as `session.status_idle`: `end_turn`, `requires_action`, `retries_exhausted`, `budget_reached` and `refusal`. It also reads `stop_details`, structured refusal information about why the thread stopped. The renderer must accept `null` there, which means there is nothing more to report.

**Input controls.** Input is disabled permanently on a terminated row. A rescheduled row needs no retry button, because the retry happens automatically.

**Shutdown.** A `session.deleted` event means the session has been deleted. It terminates any active event stream, and the session emits nothing afterward, so the panel freezes its rows and stops waiting for updates.